Every night Hana's operations scripts submit a large set of support-call recordings for transcription. She would rather have her server called back than keep checking on the job.

Zoom Scribe batch jobs can have an optional webhook callback, according to the Scribe skill in the partner-built Zoom plugin. Batch mode is the asynchronous mode submitted with `POST /jobs`, and it is followed by status checks or a webhook. The callback is configured with two settings used together: `notifications.webhook_url` plus `notifications.secret`.

Hana adds both to her batch request, next to the required `input`, `output` and `config` fields. The webhook is optional, so a job without those notification settings is still a valid shape, and in that case she would follow it by checking status.